Escape-room owners fund every Claude call made by a hint-writing tool; Anthropic has restricted the tool's maker so that it can't pay for requests itself. The developer tries to pregenerate hints for a whole season as one bulk submission, first with an owner's credential and then with the app's own. Both attempts fail at creation.

The restriction explains it. In linked billing (beta on Claude Platform), an organization that Anthropic has limited to billing customers can't use Message Batches. Creating a batch returns a `403 permission_error` with no error code.

The usual advice for batches, to send them as your operator service account and billed to you, doesn't work for this organization. The hints have to be generated outside Message Batches, as requests that an owner pays for: either with that customer's access token or with `bill_to: "user_profile"` in `billing_policy`.